**A welcome note to a new platform engineer**

Hi Ren,

Here is what you need before you touch our recurring agent jobs, which run on self-hosted Claude Managed Agents.

First, access. The self-hosted product is available on request through an organization's Anthropic account team. Ours already has it, so sign in to the Claude Console and switch to our organization.

The recurring jobs are scheduled deployments. Each one runs an agent at set times without anyone starting it, and our server creates a new session per run. They fit repeating work, such as a nightly report, and they spare us from maintaining a scheduler. They depend on the built-in roles: if we ever put our own authorization service in their place, the feature wouldn't be available.

To make one, point your client at our server and create it as you would on the hosted service. Two limits will catch you if you come from there. The only initial events our server accepts are user messages, and the only resources it accepts are memory stores. A job that needs a repository or an uploaded file can't be built as a scheduled deployment here.

Please also plan cleanup for anything you schedule. Finished runs leave their sessions behind, since the server doesn't archive them. On Kubernetes each leftover session keeps a 10 GiB volume by default (the setting is `sandbox.workspace.size`). At that size a nightly job accumulates 300 GiB over 30 days, and an hourly one adds 240 GiB every day, until someone frees the sessions' volumes.

Marguerite